A developer adding agent sign-in to a hotel-booking API has a config field called `issuer` and cannot decide whose URL belongs in it. Accepting workload authorization grants from Claude Managed Agents takes two such URLs. A grant is a short-lived JWT that identifies an agent, and the feature is in beta and available by request.

The **customer issuer** is an Anthropic URL. It identifies a customer, meaning the organization that runs the agents, and it starts with `https://identity.anthropic.com/issuers/`. The booking server compares it with the grant's `iss` claim.

**Your server's issuer** is the URL that identifies the booking company's own authorization server, for example `https://auth.example.com`. The grant's `aud` claim is checked against it.

The config therefore needs the company's own issuer, plus a stored customer issuer for each customer.